**The `managed-agents-2026-04-01` beta header**

`managed-agents-2026-04-01` is the `anthropic-beta` value that Claude Managed Agents endpoints require in addition to the API key and the `anthropic-version` header. The SDK adds it automatically on every call under six namespaces: `agents`, `environments`, `sessions`, `vaults`, `deployments` and `deployment_runs`. Memory store endpoints are the exception and take a different value, `agent-memory-2026-07-22`.

```
anthropic-beta: managed-agents-2026-04-01

client.beta.{agents,environments,sessions,vaults,deployments,deployment_runs}.*
```